**Q: How many attempts does the math-olympiad workflow make, and when does each one stop?**

Step 2 of the math-olympiad skill in Anthropic's anthropics/claude-plugins-official repository launches 8-12 attempt agents in parallel. Every agent iterates internally through solve, self-improve, self-verify and correct. It stops when self-verification passes clean twice, after 5 rounds, or when the approach is fundamentally wrong. An agent that fails or times out is retried once.

The skill calls this the Yang-Huang structure and says it achieves 85.7% on IMO. Its stated lesson is that one-shot solving isn't enough and that per-attempt refinement matters.